**Can I set a token number once and let the API handle history from there?**

*I'm prototyping a chatbot on the Claude API, and a brief wait now and then doesn't bother me.*

Yes. Compaction at a token threshold (beta) fits when you want the API to manage context inside ordinary requests. You add one parameter that sets a trigger. When input tokens reach it, Claude summarizes the older turns on the server. You append the response as usual, and the API drops whatever came before the compaction block.

The summary is written inside the request that reaches the threshold, so it cannot run in the background. Also note that compaction on demand, where your application chooses the timing, is the recommended kind wherever it is available.